To see how much activity each chat project had on a particular day, an organization can query Anthropic's organization analytics API. The data is reported per project, scoped to a given day, and paged by cursor (a marker of where one page of results ends and the next begins). The request that returns it uses the GET method:

```
GET /v1/organizations/analytics/apps/chat/projects
```

Anthropic's API reference lists this endpoint under Apps and names it Get Chat Project Usage.